Two issues land in a maintainer's queue at the Claude Cookbooks repository. One contains only random characters. The other repeats a problem someone else reported last month. She doesn't want to spend a thoughtful reply on either.

The review-issue command in anthropics/claude-cookbooks, defined in `.claude/commands/review-issue.md`, handles the two differently. For Spam/Noise, its category for gibberish, test posts, off-topic content or malicious intent, Claude is told to recommend closing without comment and to flag any security concerns. For Duplicates, issues that already exist or have been addressed, Claude is told to reference the original issue or pull request and to close as duplicate if appropriate. So the random post gets a recommendation to close silently, while the repeat report gets a pointer to the earlier one. Either closure still waits for her approval.